**Eight tools for Zoho Books contacts, items and users**

Eight tools in one Claude marketplace listing deal with contacts, items and users in Zoho Books. Contacts are covered by `get_contact`, `list_contacts` and `delete_contact`. Items are covered by `get_item`, `create_item` and `delete_item`, and users by `get_user` and `list_users`. The listing in question is the Zoho Books plugin on claude.com, which asks users to rely only on plugins from developers they trust.